**Questions and answers on subsessions, files and handlers in the Zoom Video SDK for Linux**

*Which classes support subsessions?*
Six do. `IZoomVideoSDKSubSessionHelper` and `IZoomVideoSDKSubSessionManager` are the subsession helper and manager, and both are grouped with the helpers. The subsessions category adds `ISubSessionKit` (subsession kit), `ISubSessionUser` (subsession user), `IZoomVideoSDKSubSessionParticipant` (subsession participant) and `ISubSessionUserHelpRequestHandler`, the help request handler.

*Does one class cover file transfer?*
No. Sending and receiving have separate interfaces, `IZoomVideoSDKSendFile` and `IZoomVideoSDKReceiveFile`, and the base info for a transfer is `IZoomVideoSDKFileTransferBaseInfo`.

*Do all classes in the handlers category end in `Handler`?*
Four of the six do: `IZoomVideoSDKPasswordHandler` for passwords, `IZoomVideoSDKRecordingConsentHandler` for recording consent, `IZoomVideoSDKCameraControlRequestHandler` for camera control requests and `IZoomVideoSDKProxySettingHandler` for proxy settings. The exceptions are `IZoomVideoSDKRemoteCameraControlHelper`, for remote camera control, and `IZoomVideoSDKSSLCertificateInfo`, for SSL certificate info.

*Which classes relate to networking?*
`IZoomVideoSDKNetworkConnectionHelper` is the network connection helper. The proxy settings handler and the SSL certificate info class named above are in the handlers category instead.

*Are whiteboard and annotations the same helper?*
They are separate. `IZoomVideoSDKWhiteboardHelper` covers the whiteboard and `IZoomVideoSDKAnnotationHelper` covers annotations.

*What are the command channel and CRC classes called?*
The command channel is `IZoomVideoSDKCmdChannel`, and the CRC helper is `IZoomVideoSDKCRCHelper`. Both are grouped with the helpers.